A team that wants to pass written guidance for Claude Code from one person to others has several channels available. Project repositories are one, plugins are another, and enterprise managed settings and custom subagents complete the list. What travels through these four channels is the Claude Code skill, guidance that Claude Code applies automatically to requests that match it.